`claude_desktop_deployment_configuration_updated` is the Compliance API activity type logged when an administrator creates or replaces an organization's Claude Desktop deployment configuration. That configuration tells the desktop apps of the organization's members which inference provider to use and which desktop policies apply. The activity's schema object is `ClaudeDesktopDeploymentConfigurationUpdated`, and it is returned by Anthropic's activity feed endpoint, `GET /v1/compliance/activities`. The one type covers both the first creation and later replacements.